Hoping to cover a three-day sailing regatta with one credential, the developer of a browser-based race-commentary page asks for a key lasting 72 hours. It stops working on the first day.

The credential is a short-term API key for Claude Platform on AWS, the Anthropic-operated service reached through AWS. Such keys exist for places where SigV4 request signing isn't practical, browsers included. They are created with the token-generator package for your programming language and passed to the client as `api_key`.

Three limits apply to the lifetime, and the shortest wins: the duration you request, the expiry of the credential behind the key, and 12 hours. A 72-hour request therefore yields 12 hours at best. If the underlying credential expires in 2 hours, the key lasts 2 hours. To cover the regatta, the developer has to mint fresh keys as each one expires.